**Finding out whether data needs recovery after a bucket failure**

Data from the period when a customer-owned storage bucket was failing may need recovery by Anthropic, and your Anthropic account team can confirm whether it does. For that, they need to hear from you once the bucket is working. On the Claude API, the sign to contact them is the bucket's Admin API record (fetched with `anthropic-beta: efs-2026-10-01`) showing `status.healthy` as `true` again following the failure.